`anthropic-efs-review-removal` is the only source identity (the label on an AWS STS role session) that can delete through the review role of a customer-held Amazon S3 bucket under Enterprise Frontier Safeguards (EFS) on Claude Platform. Its S3 actions are limited to `s3:ListBucketVersions` and `s3:DeleteObjectVersion`, applied to `review-cases/`, `review-summaries/` and `review-notices/`. The role's two other identities, `anthropic-efs-review-cases` and `anthropic-efs-review-responses`, each hold all the remaining grants.